**Q: Reviewing a pull request that adds `agent_toolset_20260401` to a Claude Managed Agents agent. No permission policy appears anywhere in the diff. So no policy applies?**

One does apply. The pre-built toolset `agent_toolset_20260401` in Claude Managed Agents (beta) has a default permission policy, `always_allow`, and it takes effect unless the developer configures one. You can confirm it in the response to the create call, where the tool entry carries a `default_config`:

```json
{
  "type": "agent_toolset_20260401",
  "default_config": {
    "permission_policy": { "type": "always_allow" }
  }
}
```

If `always_allow` is not what the team intends for this agent, ask the author to configure a permission policy explicitly.